**I hear agent tokens get an `nbf` claim once we upgrade self-hosted Claude Managed Agents from 0.17.0. Should our verifier require it and compute token lifetime from it?**

Do neither for now. When you upgrade from 0.17.0 or earlier, the new release adds `nbf` (not before) to agent tokens and sets it to 15 seconds before `iat` (issued at). If your service limits how long a token can live, measure that lifetime from `iat`.

Hold off on making `nbf` mandatory while a rollback is still possible. The old release doesn't send the claim, so its tokens would fail that check after you rolled back.